Elena operates a unit-conversion server whose description is identical for every caller. It sits behind a shared gateway that still forwards each person's "what can you do?" request, and she would like the gateway to answer from one stored copy.

Model Context Protocol (MCP) version 2026-07-28 lets her allow that by setting `cacheScope` to `"public"` in the `DiscoverResult` she returns for `server/discover`. The value declares that the response contains no user-specific data. Any client or intermediary, such as a shared gateway or caching proxy, MAY then cache the response and serve it across authorization contexts:

```json
"ttlMs": 3600000,
"cacheScope": "public"
```

The setting gives permission rather than forcing anyone to cache. It fits only while the response holds nothing user-specific; otherwise `"private"` limits reuse to a single authorization context.